Once Claude's reply has been cut to what the task needs and it is still long, the remaining option is to produce it more quickly. The Claude API offers two routes: pay more for fast mode, or change the model. Changing models means carrying out a migration, and the model's speed doesn't guarantee that the whole task completes sooner. If the model is bigger than the work requires, the method is a combined sweep of model and effort on the eval, the project's quality test.